**Four ways an agent name can fail**

Being too generic, having a hyphen at the start and end, containing an underscore, and running under 3 characters are the four faults that Anthropic's plugin-dev agent-development skill illustrates for Claude Code plugin agent names. In that order, the rejected examples are `helper`, `-agent-`, `my_agent` and `ag`. For names that avoid these faults, the skill lists `security-analyzer`, `api-docs-writer`, `test-generator` and `code-reviewer`.